The Claude Team plan provides centralized admin controls and centralized billing. Anthropic, in its January 28, 2026 update to the plan, said these features make it easy to manage a team. They accompany the plan's shared workspace, where teammates collaborate with Claude on projects, and its two seat types, standard and premium.